**Builders for `RequestOptions` in the PHP SDK**

Request options in the Anthropic PHP SDK moved to builders on 2025-09-02, a breaking change for code that used `RequestOptions` before that date. On the same day, streams and pages became part of the public namespace, and the client gained support for the `code-execution-2025-08-26` tool. These three changes made up version 0.3.0 of `anthropic-sdk-php`.